**Filling in a switch statement over the tool search `error_code` values on the Claude API. The `execution_time_exceeded` branch is where slow searches land, right?**

That branch won't be reached. The API does define `execution_time_exceeded`, but the tool search tool never returns it. A search that times out is reported as `unavailable`, and so is a search that couldn't run because the service was unavailable.

Put your handling for timeouts and outages under `unavailable`. The code arrives in an HTTP 200 response, inside a `tool_search_tool_result` block whose nested content has the type `tool_search_tool_result_error`. Your switch also needs cases for the two other codes that tool search produces, `invalid_tool_input` and `too_many_requests`.